**Q: So I keep going back and forth on whether to release my side project now or hold off, and it's only me working on it. From what I gather, the Lookout plugin looks at the downside of both choices. Have I understood that correctly?**

You have. The Claude marketplace listing for What If the Lookout Built This, made by Lex from SigmaStudioz, says its review weighs the harm of shipping carelessly against the harm of waiting. Delay is treated as something that can cause harm too, and it is compared with the harm a careless release could do. The listing also says the review fits the work to one person's hours, which matches your situation as a solo builder: the work is sized to the time a single person has.